A support specialist at a software company receives a ticket from one customer who says a page "just stopped working" yesterday afternoon. She needs first to locate that customer's visits among thousands, and then to see what actually happened during them.

The LogRocket plugin for Claude Code splits this into two tools. `find_sessions` filters sessions by user, URL, timeframe or events, which narrows the pile to this customer, that page and yesterday afternoon. `watch_sessions` then examines specific session details and user behavior. The plugin's listing offers a prompt for the second step that she can adapt with the customer's address: "Watch the session for user jane@example.com and tell me what went wrong".